**What happens to half a response**

A stream can end partway through Claude's answer. On a message thread (beta, header `message-threads-2026-08-12`), the SDK thread helper holds on to the partial result: completed blocks and received text both stay. The next turn isn't a continue request but a new create request carrying the whole conversation. Nothing is retried automatically. A developer who wants the interrupted turn sent again calls `send()` without messages, written `Send()` in Go and C# and `send_message()` in Ruby. With a strict tool or JSON output format, start a new thread that omits the response.